Empty output, a crash, a truncated reply and text that cannot be parsed have one thing in common: the model never delivered a verdict. That differs from a security-scanning case in which the model reports "no vulnerabilities found". When auditing an eval of a Claude application whose tasks involve detecting, classifying or retrieving items, and where "none" is a valid result, look at whether the scoring logic separates these two situations. The rule being tested is that "no answer" is not "negative answer."